A reseller registering a client company as a `passthrough` user profile on the Claude API (beta) can record that company's real-world name, where known. The same option exists for a profile that represents an individual. No profile type requires the value, and when it is sent it must be between 1 and 255 characters. In the body of `POST /v1/user_profiles`, the real-world name goes in the top-level `name` parameter.